**Plus-sign email aliases for Zoom test users**

Plus-sign aliases are email addresses that differ only in a suffix after a `+`, such as `testuser+1@company.com` and `testuser+2@company.com`. The testing guide in the Zoom plugin, part of Anthropic's knowledge-work-plugins repository, offers them as a tip for Zoom test users because they all route to one inbox. Its sample API call for creating a user follows the tip, with the address `testuser+1@yourcompany.com` and the comment "Use + alias".